**Q: How long do the model-driven hooks in Claude Code get before they time out?**

That depends on the type. A `prompt` hook, which makes a single LLM call, has a default timeout of 30 seconds. An `agent` hook, the experimental type that spawns a subagent to inspect files or run commands, gets 60 seconds by default, reduced to 30 seconds on `UserPromptSubmit`.

Both defaults can be overridden per hook with the `timeout` field, in seconds. An agent hook that runs a test suite might set `"timeout": 120`. `SessionEnd` hooks of any type instead share a 1.5-second budget, which can be raised up to 60 seconds.